Nadia looks after a hotel group's reservation system. A colleague's new agent will soon call it, and she wonders whether a sudden rush of calls could overwhelm it on launch day.

Her concern matches a week-one request in Anthropic's article "Don't let infrastructure slow down your agent build" (December 14, 2026): backend access and capacity. The agent team should ask for three things. The first is API access to each live system the agent will call. The second is each system's connection and rate limits. The third is a replica to load test with bursts and retries before the first production run.

System owners like Nadia usually own this request. Anthropic notes that exposing an API or provisioning the replica can slow it down, so Nadia and the agent team should start on both in the project's first week.